An IP practice profile has to exist before it can be adjusted. For that reason, in Anthropic's claude-for-legal repository, a user whose `~/.claude/plugins/config/claude-for-legal/ip-legal/CLAUDE.md` does not exist, or still contains `[PLACEHOLDER]` values, is to be told: "You haven't run setup yet. Run `/ip-legal:cold-start-interview` first — customize is for adjusting a profile you already have." Claude makes this check after its opening step of reading that file together with the shared `~/.claude/plugins/config/claude-for-legal/company-profile.md`, which sits one directory higher. These instructions are step one of the ip-legal plugin's `/ip-legal:customize` skill.